**No app code written yet. Is there a fast way to make the Claude API emit a real span, and how would I spot it among everything else in our backend?**

Use playground in the Claude Console. Select a workspace that your OpenTelemetry destination covers, then send a Messages API request from https://platform.claude.com/playground. A request from an application, or a Managed Agents session started in that workspace, works as well. Then open your observability platform and filter on `service.name` = `claude-platform`, which brings up the spans that the Claude API sent for the request. If nothing appears, check the destination's **Delivery** column on the Console's OpenTelemetry settings page. It can take about a minute to show **Healthy**.